# Fingerprinting uploads against unaired scripts

A radio network keeps SHA-256 hashes of unaired drama scripts and wants to spot them when staff upload files to Claude. That requires the actual bytes.

Inference hooks (Claude Enterprise only) deliver them through file checks (beta): the AI security server receives a file frame whose `file.content` takes one of two shapes. With `type` `base64`, `data` holds the whole file as the upload route received it, in padded base64 (RFC 4648 section 4). With `type` `not_sent`, `reason` explains the absence: `not_enabled` if the organization hasn't turned content on (the **Send file content** setting), `not_supported` if the upload route doesn't send content, or `null` if neither fits.

```python
import base64, hashlib

content = frame["file"]["content"]
if content["type"] == "base64":
    digest = hashlib.sha256(base64.b64decode(content["data"])).hexdigest()
else:
    reason = content["reason"]
```

This Python code still needs a policy for the `else` case.